Sandboxes that can reach the public internet could also reach their own Kubernetes cluster's API endpoint, since that endpoint normally has a public address. In self-hosted Claude Managed Agents, the `cma-sandboxes` Helm chart covers four private ranges without configuration: `10.0.0.0/8`, `172.16.0.0/12`, `192.168.0.0/16`, and `100.64.0.0/10`. Anything else in the cluster needs an explicit block under `egress.mode: publicInternet`. That means the API endpoint, written like `203.0.113.10/32`, and any node, pod, or service range beyond the four. These entries go under `egress.clusterCIDRs` in `cma-values.yaml`.